Organization setup is the prerequisite for the whole-application path of Enterprise Frontier Safeguards (EFS) on Claude Platform, where one user profile covers an entire application. If you haven't set up your organization yet, do so before getting the user profile approved. That setup includes a workspace step, and on this path you use the Claude Console to complete it.